**Setting up the machine that loads a test backup for a Kubernetes deployment**

A backup of self-hosted Claude Managed Agents is tested by loading it into a second database, named `<database>_restored`, while the deployment continues to serve clients. On Kubernetes the load is a shell pipeline, so the machine that runs it needs several things in place.

- **Two files.** These are the encrypted backup and its backup key, both created when the database was backed up.
- **`age` 1.4.0 or later.** This encryption tool decrypts the backup.
- **A matching `pg_restore`.** Its major version must equal that of your database server.
- **Local certificate copies.** If the connection string contains a certificate path, that path must lead to a copy on this machine.
- **An edited connection string.** Start from `migrate.database.url` in the server values file (or `database.url` if that isn't set), set its database to `<database>_restored`, and strip out the password.
- **The password at hand.** The command prompts for it.

After a database administrator has created `<database>_restored`, run the pipeline with your own paths replacing `cma-backup.agekey` and `cma_server-<old-version>.dump.age`:

```bash
age -d -i cma-backup.agekey cma_server-<old-version>.dump.age \
 | PGSSLMODE=require pg_restore -d '<connection-string-for-restored-database>' --no-owner --exit-on-error
```

If the load finishes without an error, the backup has passed, and the second database gets deleted. No Managed Agents server belongs in this setup. One started on the second database would rerun the turns left unfinished in the backup, contact your inference provider and MCP servers, and possibly delete stored files where the Files API is in use.